Before asking for budget, a legal operations manager needs a number showing how much lawyer time a new tool could free up each week. GC AI, a Claude-powered platform for in-house legal teams, has one reported figure. In a structured survey of more than 100 active GC AI customers, in-house legal teams reported saving an average of 14 hours per week. The manager should present it as an average that active customers reported about themselves in that survey, as given in Anthropic's case study on GC AI. Co-founder and CEO Cecilia Ziniti described how the time gets recovered: "Instead of starting with open-ended research or outside counsel calls, they begin by analyzing the issue in GC AI and then decide how to proceed."